**Q: We've got SSO working for Claude logins. Is that all we need for our identity provider to sign people into Claude connectors?**

Not quite. IdP-managed auth, the generally available option of Enterprise-managed auth on Claude's Team and Enterprise plans, needs single sign-on (SSO) enabled in two places: on Claude and on the connector. Having SSO on Claude alone covers half of the requirement. With both in place, your identity provider (IdP) signs the user into the connector. Identity is inherited from the groups and roles that the user already has in the identity provider, and members get an enabled connector automatically the first time they log in.